A DevOps lead keeps her agent definitions as files in a repository. Her team now wants the same agents on AWS, and she expects to maintain a second set of files.

She doesn't need one. Version 2.15.0 of the Anthropic CLI (`ant`), released 2026-12-01, extended `ant apply` to Claude Managed Agents on Amazon Bedrock. With `--bedrock-region` in use (or its environment variable, `ANTHROPIC_BEDROCK_REGION`), `ant apply` creates, updates and archives agents and memory stores on Amazon Bedrock, from the same files as elsewhere.

The support covers those two kinds of resource. `ant apply` stops at a skill, an environment, a vault or a deployment, because Amazon Bedrock doesn't have them. If her repository defines any of these four, she leaves them out of what she applies to Amazon Bedrock.